When sales or marketing colleagues each prompt Claude for posts, proposals and emails and have no common guidelines, no two people's results sound alike. The remedy described in one Claude marketplace listing is a shared set of guardrails for the whole team, so that the person writing the prompt no longer changes the consistency of the output. That claim is made for the Brand Voice plugin.